**Q: My understanding is that for firm associates, two answers in the litigation-legal setup get special checking before the profile is written. Is that so, and which ones?**

That's correct. When the role is `firm-associate`, the `/cold-start-interview` skill in Anthropic's claude-for-legal litigation-legal plugin tells Claude to double-check, before writing the practice profile, that the pivot fact and the seed brief were captured. The pivot fact is the fact the case turns on, and the seed brief is a prior brief in the firm's house style. The skill calls both "load-bearing." If either is missing, Claude is told to name it explicitly before writing.